An operations analyst at an online furniture retailer, Lena, has written a ticket-sorting instruction in which the category names and the customer's message run together in one block. She wants a cleaner layout to copy.

The improved prompt in the example on Anthropic's coding solutions page has four parts. It opens with a role: "You are an AI assistant specialized in classifying customer support tickets." It then wraps each input in XML tags, paired labels that mark where the input begins and ends:

```
<category_list>
{{CATEGORY_LIST}}
</category_list>

<ticket_content>
{{TICKET_CONTENT}}
</ticket_content>
```

Next come the steps: read and analyze the ticket, consider how it relates to each category, choose the most appropriate category, and explain the reasoning in detail. Finally, the prompt specifies a structure for the response.